`tfcompat` is a tool in the `tools/tfcompat` directory of Anthropic's GitHub repository anthropics/terraform-provider-anthropic. It takes two checkouts of the Terraform provider, called OLD and NEW:

```
tfcompat OLD NEW
```

The tool reports every configuration or state that a provider built from NEW treats worse than a provider built from OLD. To make the comparison, it hosts both providers offline and has Terraform validate and plan the same generated workspaces under each of them.